**Troubleshooting: `status` and `previous_status` are identical in an Activity Feed entry**

An analyst finds this first attestation (the organization's recorded value for a security control) in the Compliance API Activity Feed:

```json
{
  "id": "activity_01Hq7ZtYc4Vb2NmKx8RsPd3W",
  "type": "org_security_control_attestation_updated",
  "created_at": "2026-10-20T15:04:00.220114Z",
  "organization_id": "org_01JuY4bkwkH1x4PodBJaWmh2",
  "organization_uuid": "91012d09-e48b-438e-a489-1bebfd8fa6f9",
  "actor": {
    "type": "user_actor",
    "email_address": "priya@example.com",
    "user_id": "user_01WxYzAbCdEfGhJkMnPqRsTu",
    "ip_address": "192.0.2.34",
    "user_agent": "Mozilla/5.0..."
  },
  "control": "directory_sync_enabled",
  "action": "attested",
  "status": "accepted_risk"
}
```

A later activity for `directory_sync_enabled` shows `accepted_risk` in both `status` and `previous_status`. Matching values are expected in several cases, and `action` tells them apart.

**`renewed`:** Someone saved the same value again. One possible reason is an edited comment, since changing a comment requires a new save. The feed cannot confirm that reason, because it holds no comments and no sign that a comment exists. A same-value save that follows a `lapsed` activity also carries `renewed`; it is not labeled `attested`.

**`lapsed`:** The attestation ended automatically. On these activities, as on `renewed` ones, the two fields are always equal.

**`changed`:** Look at `created_at`. On or before October 23, 2026 (UTC), a save with the same value can be recorded as `changed`, even though that action normally means a different value. The first attestation above is dated October 20, 2026, so a second save a day or two afterward falls inside that window.

One more question cannot be settled from either activity: whether the control is automatic, manual or information-only. The feed does not record the kind of control.